**Q: Designing the layout of a memory store for a coding agent on Claude Managed Agents. Fewer big files seems tidier. Any reason to go the other way?**

Yes, the recommended structure is the opposite: many small files, each focused on one topic. For a coding agent, that could mean separate memories at `/testing_rules.md`, `/branch_naming.md` and `/past_build_failures.md`.

Two limits shape the design of a memory store, the beta feature that persists text documents across sessions. Each individual memory is capped at 100 kB, roughly 25k tokens. Each store holds at most 10,000 memories. A catch-all file that keeps growing runs toward the 100 kB cap, while the file count leaves plenty of room to split by subject.